**The Zoom Plugin's implementation pattern for call handling changes**

The "Practical implementation pattern" in the phone skill reference of the Zoom Plugin, a partner-built Claude plugin, recommends five steps for changing Zoom Phone call handling settings:

1. Read a snapshot of the current settings with `GET`.
2. Build small, typed patch payloads by subsetting, such as `holiday` or `custom_hours`.
3. Update business, closed and holiday hours independently.
4. Validate E.164 formatting, the international phone number format, for external phone numbers.
5. Store the previous settings for rollback.

The first step uses this endpoint:

```
GET /phone/extension/{extensionId}/call_handling/settings
```